# Leaf Entries and Leaf Versions in the Access Transparency Log

Anthropic maintains an append-only, signed transparency log for each organization that has Access Transparency enabled. The log is in beta and is read through the Claude Compliance API. Each record in it is called a leaf, and a leaf entry has two parts: one schema-version byte, then canonical JSON that follows RFC 8785, the JSON Canonicalization Scheme. The JSON holds the fields of that version, with values taken from the event exactly as the Activity Feed (`GET /v1/compliance/activities`) serves it.

A leaf version is a fixed set of fields, each marked required or optional.

**Version `0x01`** has 11 required fields and nothing optional:

* Nine top-level values: `id`, `type`, `created_at`, `accessed_at`, `organization_id`, `organization_uuid`, `workspace_id`, `accessor_department`, and `reason_code`
* `actor`, containing `type` and `email_address`
* `resource_details`, containing `type`, `id`, and `parent`

**Version `0x02`** keeps those 11 and adds one optional field, `user_profile_id`. It is the ID of the user profile under which the accessed or preserved data was created. A leaf that includes it has 12 keys, with `user_profile_id` sorted between `type` and `workspace_id`.

After a log begins writing a version, every new leaf uses that version until the log moves to the next one. This holds even for an event that has none of the optional fields: a log writing `0x02` stamps `0x02` on an event with no `user_profile_id`. Written leaves never change and never re-hash, so a single log can contain leaves of more than one version.

New fields, new event types, and rule changes arrive under a new version byte. A verifier that reads leaf entries therefore rejects a version byte it does not know. It also rejects any leaf whose `type` is neither `anthropic_access` nor `cmek_preserve`, the two Access Transparency event types.